A trainee on a research desk has this quarter's revenue figure but nothing to say whether it is good or bad. The earnings-analysis skill in Anthropic's financial-services repository, part of the earnings-reviewer plugin, answers this with four reference materials gathered for comparison.

Prior quarter results, from the earnings release about 90 days earlier, support the quarter-over-quarter (QoQ) comparison. The same quarter of the prior year, 4 quarters ago, supports the year-over-year (YoY) comparison. Consensus estimates show what the market expected and are needed for beat/miss analysis. Finally, if the company was previously covered, prior estimates from the last earnings update or initiation report show what was forecast for this quarter's metrics.